A new designer joins a marketing team on Monday, and the team lead usually writes out a long note about which channels matter and which noise to ignore. The lead already has a custom /message-sweep skill in Claude Cowork, saved from his own routine of sweeping unread Slack, Teams and Gmail messages into a topic-grouped list with reply drafts. That skill carries his channel list and his skip rules, meaning the messages he told Claude to leave out. He can share it. Teammates who follow the same channels get the same sorted morning sweep, and a new joiner such as the designer inherits the watch-list on day one.